The Remesh connector for Claude requires a Remesh subscription. Access through the connector is permissioned by the user's Remesh account, which means that the user sees only the workspaces and conversations that the account can access. Remesh is a research platform for structured conversations with real participants, and the connector links a user's workspace on it to Claude.